Turning a conversation into a formal spec, splitting a plan into trackable tickets and building from a spec are each handled by a separate skill in the Claude marketplace plugin Matt Pocock's Skills. A formal spec comes from `/to-spec`, and trackable tickets come from `/to-tickets`. Building from specs with TDD, short for test-driven development, is the job of `/implement`.

```
/to-spec
/to-tickets
/implement
```